The computo skill of the Plintify plugin for Claude sets out the method of the computista, the quantity surveyor, for writing a computo metrico (bill of quantities) or a computo metrico estimativo (its estimated version). The work starts from a project's papers. Plintify's listing in the Claude marketplace names those papers as reports (relazioni), the capitolato (specifications), lists (elenchi), drawing sheets in PDF and extracted DWG drawings.